`Connection test passed, but a second test failed.` is a message you may see when testing a GitHub Enterprise Server (GHES) connection for Claude Code, a capability of Team and Enterprise plans. The second test connects as Anthropic-hosted cloud sessions do, and it can use different IP addresses than the first test. If your GHES instance is behind a firewall, allow all of Anthropic's outbound IP addresses.